**`themes/<slug>.json` in a Claude Code plugin**

`themes/<slug>.json` is where a Claude Code plugin saves a color theme. The file uses the custom theme file format, the same one users write in `~/.claude/themes/`. The theme appears in the `/theme` picker under the file's `name` value, next to the user's own themes. The matching manifest key in `.claude-plugin/plugin.json` is `experimental.themes`; setting it replaces the scan of the `themes/` folder instead of adding to it.